**Questions and Answers on Building in DV360 with Markifact's Plugin**

*What is Display & Video 360 by Markifact?*
It is a plugin with a listing in the Claude marketplace on claude.com, at https://claude.com/marketplace/plugins/display-video-360-by-markifact. The plugin lets users work with Display & Video 360, abbreviated DV360, from within Claude, where they can create things, manage them and report on them.

*What can it build?*
The listing names campaigns, insertion orders and line items. It credits this work to Markifact's Display & Video 360 MCP, which is the listing's name for the component that acts on DV360.

*Does the plugin make changes on its own?*
According to the listing, it does not. The wording is "Every change waits for your approval," which leaves the decision on each change with the user.

*How does that rule apply to building?*
A new campaign is a change to DV360, and so is a new insertion order or line item. A user who asks Claude to build any of the three through the Markifact plugin should expect the change to be held until that user approves it.

*Does the listing exempt small changes?*
The listing uses the word "every" and names no exceptions.

*Whose claims are these?*
Both the list of buildable objects and the approval rule come from the plugin's marketplace listing, which describes the Markifact product in its own words.